Modifying tool definitions invalidates the whole Claude API prompt cache, but a tool can still become available mid-conversation without touching the cached prefix. The route is to leave it out of the system-prompt prefix and let tool search discover it; its definition then arrives inline in the conversation history, in the form of a `tool_reference` block. Tools are held back this way with `defer_loading`.